**Q: How do I put one ceiling on what our whole company spends on Claude usage credits each month, and how fast does a change kick in?**

Set the organization-wide monthly spend limit, available to Owners and Primary Owners on Team and seat-based Enterprise plans. It caps total spend on usage credits (usage past a seat's included limit) across the organization, regardless of any individual or seat limits.

With usage credits enabled, open Organization settings > Usage. The Usage and spend limits area shows your current limit or Unlimited. Click "Adjust limit", then either enter an amount and click "Set spend limit", or click "Set to unlimited" to remove the cap. Changes to this overall limit take effect immediately.